A data loss prevention scanner checks what Claude's tools read and wrote on staff laptops, but long file contents stop after 10,000 bytes. The developer tries setting the limit to zero, hoping for "unlimited," and receives a 400.

The Claude Compliance API's local session messages endpoint (Claude Enterprise only) caps tool blocks with `tool_use_input_max_bytes` and `tool_result_max_bytes`, each defaulting to 10,000 bytes. The value `-1` requests the server maximum, about 1 MiB for each string. Zero is rejected, and values above the maximum are clamped to it.

```bash
curl --fail-with-body -sS -G \
  "https://api.anthropic.com/v1/compliance/apps/sessions/local/clls_01HxKpLmNoPqRsTuVwXyZaBc/messages" \
  -H "x-api-key: $ANTHROPIC_COMPLIANCE_ACCESS_KEY" \
  -H "anthropic-version: 2026-10-21" \
  --data-urlencode "tool_use_input_max_bytes=-1" \
  --data-urlencode "tool_result_max_bytes=-1"
```

Blocks of type `text` are always capped at that same maximum of about 1 MiB, and no parameter raises it. A `text` block at the bound carries `"truncated": true`.